**Q: Our usual OAuth code puts all the authorization parameters in the browser redirect URL. Will that work for Linked billing on Claude Platform?**

It won't. Linked billing requires pushed authorization requests (PAR, RFC 9126). In a PAR, your back end sends the authorization parameters to `auth.claude.com` first, at this endpoint:

```
https://auth.claude.com/v1/oauth/par
```

The response gives you a `request_uri`, and you use that value in the browser redirect to the approval page at `https://auth.claude.com/oauth/authorize`.

If the `request_uri` has expired or was already used, `auth.claude.com` shows an error page and doesn't redirect the browser back to you. Recover by sending a new pushed authorization request. Claude Platform OAuth is a beta service, and these endpoints and parameters can change.